**Q: My understanding is that I don't have to add the Claude Tag beta header value myself when I use `anthropic_beta_claude_tag_slack_channels` in Terraform. Is that correct?**

That's correct. This data source in the Anthropic Terraform provider always sends `experimental-claude-tag-2026-10-21` in the `anthropic-beta` header, so you can leave its `betas` argument out and the value still goes with the request.

The optional `betas` argument (List of String) exists for further header values. What you list there is added, and it replaces nothing. The header can therefore draw on three places: the always-sent `experimental-claude-tag-2026-10-21`, the provider's own `betas`, and the values in the data source's `betas`.